The specifier `>=1,<2`, applied to the `anthropic` package, accepts 1.x releases of the Claude API's Python SDK and excludes both 0.x and 2.x. In a requirements file it reads:

```text
anthropic>=1,<2
```

It is also the fallback pin for a 0.x to 1.x upgrade when published releases cannot be checked because there is no network. In that case, report the pin as unverified.